**Q: Besides table knowledge, what else did Anthropic load into its Slack data agent, and why bother writing it all down?**

Alongside a knowledge skill covering tables and the semantic layer, Anthropic's data team mounted Claude Tag with additional analytics or runbook skills. A skill is a markdown file of instructions that Claude can reference. The set described in August 2026 included forecasting, cohort and retention analysis, funnel analysis, charting and analytical writing. The team reasoned that every data team likely has such conventions already, but they usually live in someone's head and are only occasionally documented. Writing them down as skills, in the team's view, lets Claude apply them as consistently as a data scientist would.